**Device methods in the Zoom Video SDK for web**

`ZoomVideo.getCameras()`, `ZoomVideo.getMicrophones()` and `ZoomVideo.getSpeakers()` list the available devices in the custom video guide of the partner-built Zoom plugin for Claude. Switching happens on the media stream: `stream.switchCamera(deviceId)` changes the camera and `stream.switchMicrophone(deviceId)` changes the microphone. All five calls are awaited in the guide's examples.

```javascript
async function switchCamera(deviceId) {
  const stream = client.getMediaStream();
  await stream.switchCamera(deviceId);
}

async function switchMicrophone(deviceId) {
  const stream = client.getMediaStream();
  await stream.switchMicrophone(deviceId);
}

const cameras = await ZoomVideo.getCameras();
const mics = await ZoomVideo.getMicrophones();
const speakers = await ZoomVideo.getSpeakers();
```